**Code review: recovering from a thinking block binding error on the Claude API**

A pull request handles the Claude API's 400 `invalid_request_error` for a thinking block that failed the prefix check. This plain Python helper receives `i` and `j`, parsed from the start of the error message, which reads ``messages.{i}.content.{j}: Invalid `signature` in `thinking` block. The block is bound to a different conversation.`` and goes on to suggest removing the block or setting `thinking.block_binding.prefix_mismatch_behavior` to `"drop_block"`.

```python
def recover(messages, i, j):
    del messages[i]["content"][j]
```

**Comment 1.** The position identifies only the first failing block. Manual recovery has to remove that block along with every later `thinking` and `redacted_thinking` block, in message `i` and in each message after it:

```python
def recover(messages, i, j):
    for m in range(i, len(messages)):
        content = messages[m]["content"]
        if not isinstance(content, list):
            continue
        start = j if m == i else 0
        messages[m]["content"] = content[:start] + [
            b for b in content[start:]
            if b["type"] not in ("thinking", "redacted_thinking")
        ]
```

**Comment 2.** Save the stripped history after the retry. The removed blocks must stay out of later requests.

**Comment 3.** The alternative is a beta setting: send the `thinking-binding-controls-2026-08-01` header with `prefix_mismatch_behavior` set to `"drop_block"`, on the retry and for the rest of the conversation. Claude Sonnet 5.5 and Claude Haiku 5.5 support `block_binding` only under adaptive thinking, `thinking: {"type": "adaptive"}`.

**Comment 4.** Log enough to find the cause. The investigation needs `system`, `tools`, and the messages ahead of the block, as sent now and as sent when the model produced it.